**An argument-free Anthropic client on EKS**

Application code in an EKS pod can skip passing credentials, so that `anthropic.Anthropic()` in the Python SDK authenticates to the Claude API through Workload Identity Federation. This works because the SDK picks up its federation settings from the environment by itself. The configuration lives in the Pod spec, which sets five variables:

```yaml
env:
  - name: ANTHROPIC_IDENTITY_TOKEN_FILE
    value: /var/run/secrets/anthropic.com/token
  - name: ANTHROPIC_FEDERATION_RULE_ID
    value: fdrl_...
  - name: ANTHROPIC_ORGANIZATION_ID
    value: 00000000-0000-0000-0000-000000000000
  - name: ANTHROPIC_SERVICE_ACCOUNT_ID
    value: svac_...
  - name: ANTHROPIC_WORKSPACE_ID
    value: wrkspc_...
```